Pulls from outside hosts are slow and flaky at a ski resort's mountain-top server room, so the lift-operations developer wants every container, including the connector that lets Claude read lift status, served from the resort's own image store.

The MCP tunnel stack in Claude Enterprise, the software you deploy so that Claude can call your MCP servers, can run from a private registry. The order matters:

1. Verify the release at the public addresses, before anything is copied.
2. Copy the release by digest, using a tool that keeps the digest, such as `crane copy`.
3. Point the Helm or Docker Compose deployment at the copies.

The copy covers one release only. Each time the developer plans an upgrade of the tunnel stack, the new images go into the resort's registry first.